**I thought the smart urgency listener in the email-agent demo alerts on every scored email. What are the cutoffs?**

It stays silent for low scores. In the email-agent demo (anthropics/claude-agent-sdk-demos), `smart-urgent-detector.ts` is a TypeScript listener with id `smart_urgent_detector` that runs on `email_received`, when new mail arrives. Its handler computes an urgency score capped at 10 and applies two thresholds:

```typescript
if (urgencyScore < 6) return;

const isHighPriority = urgencyScore >= 8;
```

A score below 6 ends the handler with no notification. Scores of 6 or 7 produce a notification with `priority: "normal"`. At 8 or more, the notification uses `priority: "high"`, and the listener also stars the message with `context.starEmail(email.messageId)`. Starring happens only in that top band, so an email scoring 7 is announced but left unstarred.